On a Friday afternoon, a maintainer of a library-catalog service sees that the Anthropic Terraform provider has a new release in which only the middle number of the version went up. She wonders whether she can merge the bump without checking the configuration for her book-recommendation agents.

She should check it first. The provider generally follows the conventions of Semantic Versioning 2.0.0, but "generally" leaves room for exceptions: some backward-incompatible changes can ship in a minor version. An unchanged major number is therefore no promise that the existing configuration still works. The provider is also in beta, which means resource types and their arguments can change in ways that call for updates to her code.

She treats the minor release as an upgrade that needs review, and she keeps the Terraform lock file committed so that the move to the new release happens when she decides.